Data sharing for Claude Opus 5.6 on Claude Models on Google Cloud (Google managed), which gives Anthropic access to that model's prompts and responses, begins with two steps. First, consent to the Advanced AI Safety Addendum for your project in Model Garden. Second, open the Claude Opus 5.6 model card, click **Enable**, answer the questions, and accept the terms. If you have a private offer, the second step differs: accept the offer in Cloud Marketplace and enable the model's location with the `enableModel` API. A `setPublisherModelConfig` request for each location follows these steps.